An agriculture advice bot occasionally gets a reply that seems to start over partway through: some reasoning and a tool call, a marker, then a finished answer. The developer resends the whole thing untouched, afraid that pruning would void Claude's reasoning.

The marker is a `fallback` block, and on the Claude API such a turn should be pruned. From the first time the turn is sent back, leave out these blocks where they precede the final `fallback` block:

- `thinking` and `redacted_thinking`
- client-side `tool_use`
- unpaired `server_tool_use`

Keep the `fallback` block exactly where it appeared. This removal does not break the preserved-thinking prefix check, which verifies that the conversation before a replayed thinking block is unchanged. Anthropic's Refusals and fallback page asks for it under "Continuing the conversation" and carries the full list of blocks to omit.